One action yields an image and another yields no value in the TypeScript example driver for Claude's browser use tool (beta toolset). Capturing a tab produces base64 PNG data with the type `"image/png"`:

```typescript
return { data: await this.backend.pngBase64(input.tab_id), mediaType: "image/png" };
```

That object is a `BetaScreenshotResult`, returned by the `screenshot` member. Clicking runs a single backend call:

```typescript
await this.backend.click(input.target, input.tab_id);
```

This is the `left_click` member, typed `Promise<void>`. With nothing returned, Claude (`claude-opus-5-6` in the example run) is shown "Clicked."